An online language school has a tutor that quotes its grammar lessons with attribution. The developer is drawing an architecture diagram and annotating each API call with its data handling status. He has read that passing lessons as titled, sourced passages is eligible for zero data retention and HIPAA readiness, but he doesn't know which call on the diagram the note attaches to.

Those passages are search results on Claude Platform, sent as `search_result` content blocks. Both eligibility statuses name one applicable endpoint: `/v1/messages`, the Messages API, with a `search_results` source. His annotation goes on the arrow for the Messages API request that carries the lesson blocks, in a user message or inside a tool result.

The note should give the two statuses separately. HIPAA is eligible. Zero data retention is eligible, with restrictions applying to Covered Models.